**I expected `filename` on failed project document access events to give me the document's name, but it has nothing in it. Bug?**

Not a bug. The `filename` field on the `claude_project_document_access_failed` activity in the Claude Compliance API is deprecated and is no longer populated, so code that reads the name from it needs updating.

Instead, take `claude_project_document_id` from the activity that `GET /v1/compliance/activities` returned and resolve the name through the Compliance API project documents endpoint. That route works only where the ID is present. The ID is optional, and it's absent when the failed request didn't carry a well-formed document identifier; those records still give you `claude_project_id`, the project the request targeted.